# Scope statement: image questions in a first-aid training assistant

This assistant helps trainees work through course material. It sends their photos to Claude Opus 5.6 through the Messages API, using Claude's vision feature.

**In scope**

- Explaining general medical images from the course, such as bandaging illustrations. Claude can analyze general medical images.
- Reading supply labels and wall posters, provided the important text is legible and large enough.

**Out of scope**

- Complex diagnostic scans. Claude is not designed to interpret CTs, MRIs or similar studies.
- Advice or diagnosis. Nothing Claude returns replaces a medical professional's judgment.
- Drawing or annotating. Claude cannot create a new diagram or alter an uploaded one, since it only interprets and analyzes images.

**Upload handling**

An image that is too large may be resized before Claude processes it, and that can make small print less readable. Heavy JPEG compression has a similar effect on text. The app therefore considers pre-resizing, cropping or both, but it keeps the surrounding packaging in frame instead of cutting away key context just to enlarge the words. Trainees are asked to retake photos that are blurry, pixelated or sideways, because low-quality, rotated and very small images (under 200 pixels) can lead Claude to hallucinate or err.

**When an answer looks wrong**

1. Check that the photo is clear, high-quality and correctly oriented.
2. Adjust the prompt.
3. If the problem continues, flag the output in claude.ai with thumbs up/down or reach the support team at support.claude.com.

**Oversight**

An instructor reviews Claude's interpretations. Image interpretations always need verification, more so when stakes are high, and work that demands perfect precision or involves sensitive image analysis needs a human overseeing it.